A security engineer at a government agency is writing a memo on whether the newest version of Anthropic's cybersecurity model is worth applying for. Her director wants one thing stated clearly: what does it do better than what came before?

Anthropic's claim, made on November 30, 2026, has three parts. Claude Mythos 5.2 catches more vulnerabilities than Anthropic's previous models, it is better at reproducing them, and it is better at fixing them.

Her memo should present this as Anthropic's own statement and note that the comparison is with Anthropic's earlier models. It should also cover access. In AWS GovCloud (US), Claude Mythos 5.2 is available through Amazon Bedrock to organizations verified through Anthropic's Cyber Verification Program that meet additional eligibility requirements, and not every applicant will qualify.